Reviewing a pull request for a utility company's Android app, a senior engineer named Hideo sees that a junior colleague has Zoom Virtual Agent loading in a WebView, with the bridge script injected. Nothing in the app yet receives what the chat sends back, and he wants to name the missing pieces in his comment.

Two steps of the Android WebView lifecycle in the Zoom plugin's virtual-agent skill, published in Anthropic's knowledge-work-plugins GitHub repository, cover the gap. Step five is to handle callbacks via `@JavascriptInterface`. Step six comes after it: the app routes URL actions and handoff payloads.

The colleague's work stops at step four, injecting the bridge script on `zoomCampaignSdk:ready`. Hideo's comment therefore asks for callback handling through `@JavascriptInterface` first, followed by routing for both URL actions and handoff payloads.